An external auditor hands Kwame a two-part request: show how each asset's quantity moved over the quarter, and list the individual movements with their dates. Kwame hopes a single export will cover both.

One will not. In TRES Finance, Asset Roll Forward (`ASSET_ROLL_FORWARD`) is a summary-level report, and individual transaction dates do not appear in it. The tres-report-advisor skill, in the TRES Finance plugin for Claude Code, directs Claude to recommend two exports whenever a user needs summary movement together with transaction detail: Asset Roll Forward for the quantity movement, and Transaction Ledger (`BASIC_RAW_TRANSACTIONS`) for the basic list of transactions with sender, receiver, amount and chain. Kwame exports both and sends the pair to the auditor.